# Worked example: recording a mapping break with break-trace

The break-trace skill in Anthropic's GL Reconciler plugin (repository anthropics/financial-services) diagnoses breaks, which are mismatches between the general ledger (GL) and a subledger. Its samples cover a timing break (GL posts on settle date, subledger on trade date), an FX break (WM/R 4pm versus Bloomberg close), a mapping break and a duplicate post (a trade posted twice, with one suppressed). This example follows the mapping case.

Suppose tracing shows that the mapping table assigns security ABC123 to GL account 11420, while the subledger fed account 11410.

The first task is the root cause, which must be one sentence on the pattern "⟨side⟩ ⟨did what⟩ because ⟨reason⟩". The skill supplies sample wording for this case, used below.

Next comes the JSON object, which has five fields: `key`, `root_cause`, `owner`, `expected_clear_date` and `action`. The `owner` is chosen from ops, reference-data, accounting and upstream-system. The `action` is chosen from monitor, adjust, raise-ticket and suppress. The date is either YYYY-MM-DD or null.

An illustrative result, with the key left as a placeholder, looks like this:

```json
{
  "key": "...",
  "root_cause": "Security ABC123 maps to GL account 11420 in the mapping table but the subledger fed 11410 — mapping break, raise to reference-data.",
  "owner": "reference-data",
  "expected_clear_date": null,
  "action": "raise-ticket"
}
```

Here reference-data is the owner because the statement raises the break to it, and raise-ticket is the action that matches. The statement names no clearing date, so that field is null. The timing sample does name one, 2026-05-07.